`/rewind` and `/clear` are the two ways forward that Claude Code names when an organization's policy blocks a request. Version 2.1.325 added a line under that error saying how to continue. The user can run `/rewind` and change the message, or can run `/clear`.